**Q: I'm new to this. Our organization has several Workspaces, and I only care about the keys for one of them. Do I have to download all the keys and sort them myself?**

No, the Claude API can filter for you. The List API Keys endpoint, `GET /v1/organizations/api_keys`, accepts an optional string query parameter named `workspace_id`. Set it to the ID of the Workspace you want:

```bash
curl "https://api.anthropic.com/v1/organizations/api_keys?workspace_id=wrkspc_01AbCdEfGhJkLmNpQrStUvWx" \
    -H 'anthropic-version: 2026-10-21' \
    -H "Authorization: Bearer $ANTHROPIC_API_KEY"
```

The parameter takes the Workspace's ID, and `wrkspc_01AbCdEfGhJkLmNpQrStUvWx` above is a sample to replace with your own. The filtered results are still paginated, at 20 items per page by default.